**Annotated trace: the conversation history of one client tool call**

Four messages make up a complete exchange with a client tool, a function that runs in your application rather than on Anthropic's infrastructure. This trace follows them through the Claude Messages API, using the Python SDK and `claude-opus-5-6`.

**Setup.** The tool goes in the `tools` parameter as an object with three keys: `name`, `description` and `input_schema`.

```python
tools = [{
    "name": "get_weather",
    "description": "Get the current weather for a given location.",
    "input_schema": {
        "type": "object",
        "properties": {
            "location": {
                "type": "string",
                "description": "City and state, e.g. San Francisco, CA",
            }
        },
        "required": ["location"],
    },
}]
```

**Message 1, user.** "What's the weather in San Francisco?"

**Message 2, assistant.** The response ends with `stop_reason: "tool_use"` and contains a `tool_use` block (a response can hold several). The block's `name` identifies the tool, `input` holds the arguments, and `id` labels this particular call. Here `name` is `get_weather` and `input` is `{"location": "San Francisco, CA"}`.

```python
tool_use = next(block for block in response.content if block.type == "tool_use")
```

**Message 3, user.** Your code performs the lookup. It then appends Claude's content as an assistant turn, followed by a user turn carrying a `tool_result` whose `tool_use_id` repeats the call's `id`.

```python
weather = "15 degrees Celsius, partly cloudy"
messages += [
    {"role": "assistant", "content": response.content},
    {"role": "user", "content": [
        {"type": "tool_result", "tool_use_id": tool_use.id, "content": weather}
    ]},
]
followup = client.messages.create(
    model="claude-opus-5-6", max_tokens=1024, tools=tools, messages=messages
)
```

The second `messages.create` request passes the same `tools` list as the first.

**Message 4, assistant.** A `text` block answers the original question, for example: "The current weather in San Francisco is 15 degrees Celsius with partly cloudy skies."